**Q: My legacy thinking settings still run without errors after switching Claude models. So they're fine to leave alone, right?**

Running without errors doesn't show that the settings are harmless. One measured Claude migration looked at two forms of a legacy thinking configuration. A dated budget-tokens shape was rejected outright. The period-correct form, which did run on every model, inflated cost instead of crashing. That second outcome is the worse one: a rejection makes you fix the request, while extra spend gives you nothing that forces you to notice it. Include thinking settings in your audit of Claude API request parameters, and finish that audit before taking cost measurements that you plan to rely on.